**Adversarial reviewers in step 3**

Adversarial reviewers check the implementers' translations in step 3 of Anthropic's process for code migrations with Claude Code. Two of them evaluate the work using separate contexts, and any disagreement between them goes to a third agent. When a reviewer keeps catching the same mistake across files, the fix is not made file by file. One sentence is added to the rulebook, the set of translation rules, and the affected batch is regenerated. The rulebook keeps growing through this step, and the code never gets hand-patched against it.